**Q: What kind of AI agent are companies most likely to build next?**

Research and reporting agents, going by the survey behind the 2026 State of AI Agents Report on claude.com. Asked which types of agents their organization intended to build in the next 12 months, 56% of respondents chose research and reporting, more than any other category. Interest rose with company size: 44% of startups and SMBs (small and medium-sized businesses) named it, compared with 57% of mid-market companies and 58% of enterprises. The report notes that this lead was strongest among mid-market and enterprise organizations. These figures describe intentions at the time of the survey, not agents already deployed.